**We're on a Claude Console organization. Can we group cost by project or project tag?**

No. Grouping by project and grouping by project tag in the Usage and Cost Analytics API are available only to Claude Enterprise organizations, and only those with access to project tags. A project tag is a label an organization puts on a claude.ai project, made of a key such as `cost_code` and a value such as `CC-4410`. Both groupings are in beta, under the beta header `analytics-usage-cost-2026-08-24`.

In a Claude Console organization, the alternative is to break down cost by workspace with the Usage and Cost Analytics API. For an Enterprise organization, the request also needs an Analytics API key with the `read:analytics` scope, and a parent organization's key can't report by project tag.